# Line by line: creating the `tunnel-setup` Secret for an MCP tunnel

In a Helm install of a Claude Enterprise MCP tunnel, the setup token option leaves certificate creation to the stack's setup component. An Owner supplies a setup token, with which the component adds its certificate authority (CA) through the tunnel certificate API, which is in beta. The token reaches the cluster as a Secret. Run this in bash or zsh, with your install's name as the namespace if it isn't `mcp-tunnel`:

```bash
kubectl -n mcp-tunnel delete secret tunnel-setup --ignore-not-found
(
  printf 'Setup token: '; read -rs TOKEN; echo
  [ -n "$TOKEN" ] && printf %s "$TOKEN" |
    kubectl -n mcp-tunnel create secret generic tunnel-setup \
      --from-file=setup-token=/dev/stdin
)
```

- The first line removes any earlier `tunnel-setup` Secret.
- `read -rs TOKEN` is the silent prompt where you paste the token.
- `[ -n "$TOKEN" ]` stops an empty paste from creating a Secret.
- `--from-file=setup-token=/dev/stdin` stores the value under the key `setup-token`.

Success looks like `secret/tunnel-setup created`.

The install then runs the setup component first. It writes its CA and the proxy's server certificate to a different Secret, `mcp-tunnel`. The CA key in there is open to anyone who can read the namespace's Secrets.

None of this applies if you bring your own certificates, meaning your own CA or your own server certificate. In that case, a setup token that the tunnel already has must be revoked and the tunnel's CAs checked before you set up the certificates.